**Worktree sharing and `ENABLE_CLAUDEAI_MCP_SERVERS` in Claude Code 2.1.63**

Claude Code 2.1.63 made project configs and auto memory shared across git worktrees of the same repository. Auto memory is where Claude automatically saves useful context. The release also added an environment variable for opting out of making claude.ai MCP servers available:

```bash
ENABLE_CLAUDEAI_MCP_SERVERS=false
```